About two weeks after Claude Managed Agents launched in beta on April 8, 2026 as a managed harness for autonomous Claude agents, the standard `managed-agents-2026-04-01` header began to cover another capability. Developers already sending that header had the right one for it. The capability, released in beta on April 23, 2026, was agent memory.